Tunde Ogunbanjo runs a small genomics core and likes to know exactly what a connected tool can call before he recommends it to the labs he supports. He is reviewing a Claude plugin for looking up proteins from public genomes and metagenomes.

The plugin is mgdb, which gives Claude read-only access to that database, and its marketplace listing names its tools. Apart from the Foldseek- and AFDB-named tools, they are:

```
search_fast
expand_clusters
protein_hash
protein_get
protein_pfam
protein_dnds
protein_loci
contig_get
contig_samples
sample_get
gtdbvr_get
gtdbvr_by_genome
seq_search
seq_search_status
expand_uniref50
```

Several names line up with what mgdb is described as doing: looking up proteins, showing Pfam domains, nearby DNA and samples, and searching by sequence. Tunde copies the list into his review notes.